Dmitri leads an open-source database driver and wants his automated pull request check to look at files outside the diff and point out problems in review threads. For a custom classifier in Claude Approvals, in public beta on Team and Enterprise plans, the `tools` list in `def.yml` lets a run do more.

```yaml
tools: [findings, comment, code]
```

The `findings` entry reads parts of the pull request's review threads, reports findings as new threads, and resolves or reopens its own, with a limit of 16 open threads. The `comment` entry posts one comment of up to 5,000 characters. The `code` entry reads files beyond the diff, read-only.

Listed tools also work on pull requests from forks and outside contributors, which matters for Dmitri's project. A pull request's author can write text that steers how a run uses them.